Every Model Context Protocol (MCP) host that agents should use must be named individually in self-hosted Claude Managed Agents. Permitting `mcp.example.com` does nothing for `eu.mcp.example.com`, since a hostname doesn't cover its subdomains. No host is permitted at the outset, which leaves agents unable to reach any MCP server until you add one and apply the change. The names go in the settings file, inside the `mcp` section that is already there if one exists, under `mcp.allowed_hostnames`.